The `anthropic-version` header has the value `2026-10-21` on every cURL request that sets up customer-owned storage on Google Cloud Storage through the Claude Platform Admin API. It always travels with the beta header of Enterprise Frontier Safeguards (EFS), the beta feature under which a bucket in your own cloud account keeps a workspace's Sealed Safety Data:

```
anthropic-version: 2026-10-21
anthropic-beta: efs-2026-10-01
```

The two dates differ, so copy each value exactly.